**Q: Jentic just gives Claude one search tool, right?**

No, it provides three. A tool here is a named function that Claude can call, and Jentic's listing in the Claude marketplace names these:

- `search_apis`
- `load_execution_info`
- `execute`

So `search_apis` is one tool of three, and it sits beside `load_execution_info` and `execute`. Jentic as a whole lets users search more than 10,000 APIs from inside Claude. A user describes in plain language what they are building and gets back the APIs that fit, along with their endpoints, auth, and rate limits.